**Controlling recordings, commanding users and listing devices in Zoom Contact Center**

A developer who needs to control an engagement's recording sends PUT to `/contact_center/engagements/{engagementId}/recording/{command}`, whose operation ID is `engagementRecordingControl`. Command control of a user goes through POST `/contact_center/users/{userId}/commands` (`userControl`), and a user's devices come back from GET `/contact_center/users/{userId}/devices` (`Listuserdevices`). These three endpoints make up the whole Call Control tag of the Zoom Contact Center API, as recorded in the endpoint inventory of the partner-built Zoom plugin's rest-api skill in anthropics/knowledge-work-plugins.